A product manager at a wearables startup is not a lawyer. She wants to know whether anyone's patent could block her speech feature before the launch date, so she runs `/ip-legal:fto-triage` from the ip-legal plugin in Anthropic's claude-for-legal repository. The skill is a structured first look at potentially blocking patents.

Before any output is issued, a non-lawyer gate applies. The skill tells Claude to read `## Who's using this`, and if the Role there is Non-lawyer, to state: "This output is a research triage, not legal advice." The warning explains why. Launching, continuing to sell, or investing in the product on the triage alone has legal consequences, including strict liability for patent infringement, with enhanced damages for willfulness. It ends the point directly: "Patent counsel needs to evaluate before you move."